One verified reply per session is the limit set by the Linear bridge quickstart for Claude Managed Agents in anthropics/claude-quickstarts. Without it, a workspace credential holder could message an already signed session and have the following idle event carry their words into the issue. After a delivery, or a final decision not to deliver, the bridge removes the signature from session metadata and rejects any further idle for that session. Failures worth retrying are the exception: the signature stays so verification still passes next time. The metadata key removed this way is `linear_route_sig`.